**The production pin as the review gate in Managed Agents**

The production pin is the agent version number that production callers pass when they open Managed Agents sessions. It should be treated as the gate for prompt changes. Creating a version is exploratory, since unpromoted versions sit on the server with no traffic as long as callers are pinned. Changing the pin is what alters production behavior, so that config update is the one that goes through the team's normal review process.